**Odd incident: our custom `send_invoice` tool ran after the Claude Managed Agents session had been interrupted. The handler is basically this Python:**

```python
if event.type == "agent.custom_tool_use" and event.evaluated_permission == "ask":
    if approved_by_user(event.name, event.input):
        ...  # confirm, run the tool, send the result
```

**How did that happen?**

The call closed while your reviewer was deciding, and the handler never checked. In Claude Managed Agents (beta), an interrupt or another client's denial can close a call during approval, and a basic loop keyed on `evaluated_permission` runs the tool anyway.

That style of loop has two more gaps. It looks only at `agent.custom_tool_use`, so confirmation requests for built-in or MCP tools go unanswered. It also does nothing about dropped streams or restarts. For production in Python, TypeScript, or Go, consider the SDK's tool runners, which reconnect for you.